A developer might work with ngrok through the agent CLI and ngrok.yml, or through one of the ngrok SDKs in Go, JavaScript, Python or Rust. For guidance on applying an endpoint and Traffic Policy in whichever of these the developer is using, the Ngrok Agent Skills plugin for Claude provides a dedicated skill. Its name is ngrok-surfaces.